A volunteer who manages publicity for an animal shelter has just installed a Claude plugin to look after the shelter's small Facebook and TikTok ad accounts. Nothing is linked yet, and she has no idea what to do first.

The Windsor.ai for Social Ads plugin includes a skill for this moment, named `social-ads-get-started`. Its purpose is to set up the plugin and get the user to a first answer. That includes signing in to the Windsor.ai social ads MCP server and connecting ad accounts from Meta Ads, TikTok Ads, LinkedIn Ads, Pinterest Ads or Snapchat Ads. For the volunteer, this means signing in and connecting the shelter's Meta Ads and TikTok Ads accounts. The same skill also covers reconnecting accounts, so it applies again if one of the shelter's accounts has to be linked a second time.